Terminology compliance, in the brand-voice-enforcement skill of Tribe AI's Brand Voice plugin, means that preferred terms are used and prohibited terms are absent. The skill's LinkedIn post example demonstrates the second half of that check. Its rewritten launch announcement avoids "revolutionary" and "game-changing", and the annotation marks both words as prohibited terms. The example is built around a fictional B2B SaaS company, and during real enforcement the specifics come from the user's actual brand guidelines and context.